If people have already added 30 credentials to a Claude Tag Bundle, the Claude Tag API (beta, Claude Enterprise organizations only) can add 70 more before the Bundle is full. The ceiling is 100 credentials per Bundle, whoever added them. An add request sent after the hundredth credential is in place gets a `400` response whose error code is `credential_limit_exceeded`.